**Scenario of the Zoom plugin's AI-powered Team Chat bot**

The AI-powered Team Chat bot use case in the Zoom plugin (part of Anthropic's knowledge-work-plugins repository) sets out four things that the chatbot is meant to do. It should respond to natural language queries. It should be able to trigger the creation of a Zoom Meeting. It should be able to search and retrieve chat history. Finally, it should provide intelligent assistance across Zoom products. These are the goals of the bot that a developer builds, with Claude or GPT handling language understanding.